Claude Managed Agents has beta status, and that status extends to its cloud sandboxes, the isolated Linux containers that Anthropic runs for agents. Its beta header is `managed-agents-2026-04-01`. Three platforms offer the feature: the Claude API, Claude Platform on AWS, and Claude Models on Google Cloud (Anthropic managed). On each of the three, the availability is beta.